Keeping the clock synchronized matters for anyone running the Claude Tag sample gateway, since its expiry check makes no allowance for clock skew. That is stricter than the Claude Tag documentation, which permits as much as 60 seconds of skew on identity tokens that have a 10-minute lifetime. The zero tolerance comes from `leeway=0` in `gateway/auth.py` of the `anthropics/claude-tag-wif-gateway-sample` repository.